Tomás has just edited his Claude Code plugin and has three questions: is the manifest well formed, does the plugin behave as intended, and how can he tune one skill while chatting with Claude?

Each question has its own tool. `claude plugin validate` checks the plugin's files for syntax and schema errors, not behavior. `claude plugin eval` (Claude Code v2.1.269 or later) tests behavior by running the plugin against test cases and scoring the results. For iterating on a single skill inside a Claude Code conversation, the skill-creator plugin runs a similar comparison.

The last two keep separate formats. The skill-creator plugin uses its own `evals/evals.json`, and neither tool reads the other's case files. If Tomás has cases written for skill-creator, `claude plugin eval` won't pick them up, and skill-creator won't read cases written for `claude plugin eval`.